`rendered.yaml` is the file to inspect when preparing a Helm upgrade of a Claude Enterprise MCP tunnel. Produce it from the directory that holds `values.yaml`, filling in the chart version and digest that you verified:

```bash
helm template mcp-tunnel \
  oci://us-docker.pkg.dev/anthropic-public-registry/charts/tunnel:<chart-version>@<chart-digest> \
  -n mcp-tunnel \
  -f values.yaml > rendered.yaml
```

Then read every `image` entry. The upgrade continues only if each one has a digest that you verified or built for this release.